**Stopping new runs for one user or for all**

Since a block by the IP allowlist (beta) lets cloud scheduled tasks keep starting, a Claude Enterprise organization has to end them another way. One person's new runs stop when that person is removed from the organization or loses every custom role granting the scheduled tasks permission. Stopping all members' new runs is up to an owner, with the caveat that Claude in Slack's scheduled tasks can continue. The owner goes to **Organization settings** in claude.ai, opens the Capabilities settings page, finds **Remote sessions**, and turns off **Scheduled tasks**.